A news-digest startup runs its experiments in one workspace and its morning newsletter in another. Before moving a heavy batch job into the experiments workspace, the developer wants the limits for that workspace alone, not the whole organization's.

The Claude Platform Admin API has a per-workspace endpoint for this: `GET /v1/organizations/workspaces/{id}/rate_limits`. The Python SDK, in releases from August 26, 2026 on, takes the workspace ID as the argument:

```python
for limit in client.beta.organization.workspaces.rate_limits.list(workspace_id):
    print(limit)
```

The CLI command is `ant beta:organization:workspaces:rate-limits list`. Organization-wide limits come from a different endpoint, `GET /v1/organizations/rate_limits`. The workspace list supports pagination, which the Python loop above handles. On API version `2026-10-21`, each response has `group.type` in place of the old `group_type` field, and no error flags the change.